A platform engineer at an online retailer worries that a hidden weakness will only show itself during the holiday rush. She would rather break things on purpose now than discover the problem at peak traffic, and she wants her AI assistant involved. Browsing the Claude marketplace, she finds the Steadybit connector. Steadybit is a reliability and chaos engineering platform, and a chaos experiment on it injects a fault into a system so that the team can study what happens. The connector's stated purpose is to find reliability risks in systems through three activities: designing chaos experiments, running them, and analyzing them. She adds it from the Steadybit listing with the "Add to Claude" button.